**Q: Requests from our Legacy ZDR workspace fail when we call a Claude model that requires data retention. I thought the workspace could use any model. What's going on?**

A workspace on Legacy ZDR (Zero Data Retention) can use a model that requires data retention only when Anthropic has authorized your organization to use that model under Legacy ZDR. Without that authorization, requests to the model fail.

You have two other places to send them. One is a workspace that uses Enterprise Frontier Safeguards (EFS), the beta ZDR offering for eligible organizations that writes Sealed Safety Data to storage you own. The other is a workspace on Anthropic-managed storage, where Anthropic stores encrypted copies of your prompts and responses.